**What happens to my tool definitions during tool search, and does ZDR eligibility imply HIPAA?**

*I read that the Claude API's tool search tool is ZDR eligible. I took that to mean HIPAA eligible as well. Also, is my catalog kept somewhere between calls?*

The two statuses are separate. The tool search tool, which lets Claude find and load tools on demand, is eligible for zero data retention (ZDR), with restrictions that apply to Covered Models. It is not HIPAA eligible.

As for the catalog, tool search is a server-side tool run by Anthropic. The tool definitions in your request are searched in memory for each call, and nothing is stored after the response. This data handling applies to `/v1/messages` requests that use the tool.